**Decision Guide: The Criteria Behind Athena Intelligence's Choice of Claude**

Athena Intelligence builds an autonomous agent for knowledge work, with customers in regulated industries. Anthropic's case study records what the company needed from a model and why it picked Claude. The assessments below belong to founder and CEO Brendon Geils and his team, who spoke of Claude in general rather than of one version.

**The conditions to be met.** Athena's customers have analysts who spend most of their time on repetitive, low-value tasks. Their data is scattered over dozens of systems and is seldom clean, with poor documentation, legacy formats and conflicting sources. Their industries demand accuracy, transparency and auditability at every step.

**The stated requirement.** Geils said: "We needed a model that could reason through ambiguity, follow complex instructions, maintain quality across long workflows, and explain its reasoning within strict compliance frameworks." His conclusion was that "Claude was the best fit."

**Does the model follow long instructions?** According to Geils, Claude reliably executes complex, detailed, multi-page instructions where other models drift or generate false information. He called this "the difference between an AI that demos well and one that operates in production."

**Does quality hold as complexity grows?** The Athena team said Claude stayed consistent across workflows with dozens of decision points and hundreds of pages of context, while competitors degraded.

**Can it handle imperfect data and show its work?** Geils noted that Claude makes professional-grade decisions about conflicting data sources, incomplete information and when to ask for clarification. He added that it explains its reasoning at every step, which is critical for audit, compliance and legal work.

**Will compliance teams accept it?** Geils said that Anthropic's commitment to responsible AI aligns with regulated customers' requirements and builds confidence among those teams.